**The organization ID in the EFS setup command**

The organization ID in the **Connect storage** dialog's command for Enterprise Frontier Safeguards (EFS, in beta) must stay as shown, like the rest of the command, so that the external ID and role names are right. Otherwise **Test setup** can fail to assume the verify role. If you changed it, run the dialog's command again. Should Terraform then stop because the organization ID changed, its message says what to add. With CloudFormation, a stack name that differs from the dialog's is handled like a changed `RoleDigest`: check **Created time** and the `BucketName` output of the stack whose deploy succeeded.